A site reliability engineer wants Claude Code usage on two dashboards, one for finance and one for engineering, with each record showing who did the work. His existing collector listens only for gRPC.

The Claude apps gateway, a self-hosted service between Claude Code and the model provider, fans telemetry out using the OpenTelemetry Protocol (OTLP) over HTTP. Each export is stamped with the user's identity, and both protobuf and JSON encodings work. He lists his destinations under `telemetry.forward_to`, and the gateway relays the exports it receives to them.

His collector is the obstacle: OTLP/gRPC is not supported, and the gateway speaks OTLP over HTTP only. Each destination has to accept OTLP/HTTP. When no destination is configured for a signal, the gateway accepts that signal and discards it.